Three things are needed to revise a Claude Managed Agents agent with the PHP SDK: the agent's ID, its version, and the new field values. Given an `$agent` object from an earlier create call, the first two are `$agent->id` and `$agent->version`. They are passed to `$client->beta->agents->update()`. Because versions are immutable, a change yields a fresh version number, available as `version` on the response.

```php
$revised = $client->beta->agents->update(
    $agent->id,
    version: $agent->version,
    system: 'You review pull requests and explain each suggestion.',
);
$latestVersion = $revised->version;
```